**Sequence: from request to status colors in business-pulse**

Anthropic's small-business plugin, found in the GitHub repository anthropics/knowledge-work-plugins, includes a skill named business-pulse. Its product is a single cross-functional page for a small or medium business owner, synthesized from live data in every connected tool and pointing to the one most important thing to act on today. The first two steps of its instructions to Claude run in this order.

1. **Look up the mapping.** The file `reference/data_sources.md` says which tool supplies which metric.
2. **Dispatch everything at once.** All calls to connectors, the integrations to the owner's tools, go out in one parallel batch. The skill forbids pulling serially, on the grounds that latency would make a 30-second skill a painful wait.
3. **Read the cutoffs.** Step 2 begins with `reference/thresholds.md`, which holds the red, yellow and green boundaries.
4. **Age the receivables.** AR (accounts receivable) aging groups open QuickBooks invoices by days since the due date, in bands of 0–30, 31–60 and 61+.
5. **Measure pipeline coverage.** This figure is the weighted pipeline in HubSpot divided by the monthly revenue target.
6. **Find the revenue trend.** The comparison is either this month's QuickBooks revenue versus the prior month, or 7 days of PayPal or Square activity versus the 7 days before.
7. **Assign statuses.** Every section gets green, yellow or red according to the cutoffs.
8. **Account for gaps.** Where a tool returned nothing, the metric reads "n/a" and the appendix notes it.